The web fetch tool definition in the Claude Messages API has a `type`, such as `web_fetch_20250910`, and `"name": "web_fetch"`. Six optional parameters can follow: `max_uses` limits the number of fetches, `allowed_domains` and `blocked_domains` restrict domains (never both together), `url_sources` controls which URL origins count, `citations` turns on citations for fetched content, and `max_content_tokens` sets the maximum content length in tokens.

```json
{
  "type": "web_fetch_20250910",
  "name": "web_fetch",
  "max_uses": 10,
  "citations": {"enabled": true},
  "max_content_tokens": 100000
}
```